A records manager at an engineering firm reads the Claude changelog each month, looking for a way to keep certain marked documents and messages away from the assistant her colleagues use. The firm is on the Claude Enterprise plan, and she wants to know whether such a control has been released to all eligible customers.

It has. Anthropic announced in the Claude changelog, under the title "Block files and email by sensitivity label, now generally available", that sensitivity label blocking became generally available on the Enterprise plan. The feature blocks files and email according to their Microsoft Purview sensitivity labels, the markings that Microsoft reports for that content. Anthropic states that the blocking works on a best-effort basis, so the records manager can propose it to her firm with that limit stated.